Two co-founders of a spreadsheet-formula helper on the Claude API need a rule for dropping an expensive model tier from their cost tests. One suggests dropping anything that "looks pricey."

The cost-plausibility screen of a Claude model × effort search sets a stricter bar. A tier leaves the grid of tiers and effort levels, and becomes the above-grid extension (a quality probe rather than a cost candidate), only when both conditions hold:

1. No projection within the documented error band brings its low-effort cell in under the next tier down's medium-effort cell.
2. No measured or reported token-economy evidence suggests the tier closes that gap, by spending fewer tokens per task, in this workload's regime.

If either condition is unmet, the tier stays in the grid. The founders record the verdict and its basis in their pre-registration.